The process-letter skill in Anthropic's Investment Banking plugin (anthropics/financial-services) includes four further items among the contents of a final bid or second round letter. Regulatory analysis covers antitrust filing requirements and timeline. Key personnel terms cover employment agreements, compensation and rollover equity. A binding versus non-binding item clarifies what is binding at this stage. Evaluation criteria explain how bids will be evaluated: price, certainty, speed and fit.